`export ANTHROPIC_LOG=info` is the shell command that switches on logging in the Anthropic Java SDK, the library for calling the Claude API from Java applications. It assigns the value `info` to the `ANTHROPIC_LOG` environment variable. Replacing `info` with `debug` keeps logging on and makes the output more verbose.

```bash
# enable logging
export ANTHROPIC_LOG=info

# or, for more verbose logging
export ANTHROPIC_LOG=debug
```